**Q: After the rounds of a math-proof siege are over, which kind of worker checks the draft and makes the final attempts?**

That depends on how far the rounds got. The stage after the loop of `/math-proof:siege` is called the proof tail, and its workers handle the extra-query waves, the commit wave and r3_verify, the query that checks the draft proof. They use `math-proof-worker-deep` if a wave of workers ran in round ESC_ROUND or later, where ESC_ROUND is the round at which the skill moves to its higher-effort workers. The test is R ≥ ESC_ROUND, with R taken from state.md. If no wave ran that late, the proof tail's workers use `math-proof-worker`.